**Naming a session and passing several plugin directories in Claude Code**

Passing more than one plugin directory to Claude Code means writing `--plugin-dir` once per directory. The one-path rule was introduced on March 14, 2026 in release 2.1.76 so that subcommands could be supported. For giving a session a display name as it starts, the same release provided `--name <name>`, shortened to `-n`.

```bash
claude --plugin-dir ./first --plugin-dir ./second
claude -n refactor
```